A team planning to add live Zoom co-browsing help to its forms starts by finding the forms that customers abandon most and checking its industry's privacy requirements. Next come the technical steps: an auth server that uses JWT authentication, then integration of the customer SDK. After that, support agents are trained on co-browsing and privacy controls, and the team measures results and iterates using analytics. This six-step sequence closes the Zoom plugin's Form Completion Assistant use case in anthropics/knowledge-work-plugins.